**Worked example: moving Claude users to a new email domain**

A company on a Claude Team plan signs in through Google Workspace single sign-on (SSO) and is moving from `oldco.example` to `newco.example`. It wants everyone to stay on their existing Claude accounts. The company has no Google directory sync (SCIM), so the method below is available. An organization using SCIM could not follow it, because SCIM always sends the primary email; it would keep the old domain as primary for Claude users and add the new one as an alias.

1. The admin verifies `newco.example` in Claude and leaves `oldco.example` verified.
2. In Google Workspace she creates a custom user attribute and completes it for every person assigned to the Claude app. Raj has a Claude account, so his value is `raj@oldco.example`. Mei has no account yet, so hers is her own address. No entry stays blank, since that person might not be able to sign in.
3. In the Claude SAML app she switches two settings from Primary email to the custom attribute: the source of the `email` attribute under Attribute mapping, and Name ID under Service provider details. Each value has to remain the same for a user whose primary email changes.
4. She changes the primary email for three test users, who sign in with SSO and find their chats.
5. She turns on Require SSO for both domains, so that nobody reaches a new, empty account by signing in another way with a new address.
6. She changes the remaining primary emails and keeps old addresses as aliases, because account emails such as data export codes still go there.

Afterward, both SAML settings stay as they are, and each newly assigned user gets the attribute filled in.